Knitters asking a pattern-design app for a sweater plan wait in silence, then watch a fake typewriter effect replay text that has already fully arrived. The animation only adds delay, because Claude Managed Agents by default emits each `agent.message` after the model request that produced it completes.

What the app needs is event deltas, a beta feature of Claude Managed Agents that delivers response text incrementally while the model is still generating it. In the Python SDK, the opt-in goes on the stream:

```python
with client.beta.sessions.events.stream(
    session.id, event_deltas=["agent.message"]
) as stream:
    for event in stream:
        ...
```

The connection now carries `event_start` and `event_delta` events that the app can render as a live preview. Previews are a best-effort display aid. The buffered `agent.message` is always the authoritative record, so the finished pattern should be drawn from it once it arrives.